**Matching the agent's reported hostname to a real container**

*The agent gave me a `cma-sandbox-...` hostname. I'd like to see that same container from the host side. What's the filter?*

On the self-hosted Claude Managed Agents Compose stack, sandbox containers (the ones that run a session's tools) are tagged with the Docker label `cma-server.sandbox`. Keep the chat open, switch to the terminal you use for `docker compose`, and run:

```bash
docker ps --filter label=cma-server.sandbox
```

The container the agent named appears in the output. Timing matters, because a sandbox exits about a minute after the turn ends. When the list comes back empty, tell the agent to run `hostname` once more and repeat the `docker ps` command while the reply is still in progress.